**Q: I sent my manager the HTML page I made from our Claude eval, and she replied, "Is 0.31 good or bad?" What did I leave out?**

The page didn't introduce itself. A page you build for a Claude eval or hillclimb, beyond the builder's `report.html`, should open by stating the flow (the eval workflow it belongs to), cases x reps, the grader, the model and the build time, plus one plain sentence about what the page shows. Include whichever of those exist so far; an early page may not have a grader yet.

Her question points at the other requirement: any score needs a statement of what it measures and which way is better. For example: "Share of replies with a formatting error; lower is better."